**I gave my agent an output schema and I see messages coming through, but which one holds the actual data?**

Look at the result message, which arrives when the agent finishes. For a Claude Agent SDK run that was given a schema through `outputFormat` (TypeScript) or `output_format` (Python), that message includes a field named `structured_output`, and the field contains the validated data matching your schema. The name is the same in both languages. In TypeScript the result message has `message.type === "result"`, and in Python it is an instance of `ResultMessage`. Confirm that the result isn't an error before reading the field, because a run that can't pass validation within the retry limit produces an error result instead of structured data.